**Q: I grouped a Salesforce SOQL query and my results have fields called `expr0` and `expr1`. What are those, and which aggregate functions can I use?**

With `GROUP BY`, the response records are of type `AggregateResult`, and they have aliased fields. The aliases run `expr0`, `expr1` and so on, or you can supply your own alias in the `SELECT` list.

The Salesforce API reference in the salesforce plugin of Anthropic's claude-tag-plugins repository lists these aggregates: `COUNT()`, `COUNT(field)`, `COUNT_DISTINCT(field)`, `SUM()`, `AVG()`, `MIN()` and `MAX()`.

```
SELECT AccountId, COUNT(Id) FROM Opportunity GROUP BY AccountId
```

When you need subtotals, group with `GROUP BY ROLLUP(...)` or `CUBE(...)`.